A florist finishes answering setup questions and worries that the assistant took "four people" to mean four employees besides herself. She wants to see what gets recorded. The smb-onboard skill in Anthropic's Small Business plugin tells Claude to show the draft business profile, wait for the owner's approval, and only then write it.

The skill's good example opens with "Here's what I'm about to save as your business profile — let me know if anything needs fixing:" and closes with "Look right? I'll save it once you confirm." Its bad example is simply "Got it, I've saved your business profile!"

According to the skill, silent writes feel intrusive and remove the owner's chance to correct misheard answers. A preview confirms that Claude understood correctly, and it often surfaces a correction the owner would not have volunteered.